**variance-commentary**

`variance-commentary` is a skill in the Month End Closer plugin in the Claude marketplace. It writes flux commentary, meaning explanations of changes in account balances, for every profit-and-loss (P&L) and balance-sheet line over threshold. The commentary compares the current period with the prior period and with budget, and it explains the driver from the underlying activity.